**Bad contents, uid 65534, or a 9p share when Claude Code won't start on an SSH host**

Some settings-file failures on a Claude Desktop SSH host end the repair early. A contents-only fault needs nothing more than rewriting the file with your own time-limit number. A file system named in the error details means that owner and mode changes are useless. Swapping in a new folder is useless too when the details name a 9p share, or place `/` or `/etc` on that file system, or say either shows uid 65534; then follow the details or remove the file. The file in each case is `/etc/claude-desktop-ssh/settings.json`.